Testers at a fitness-app company attach the exact plugin build to each bug report. Their Python helper uses whatever file name the server suggests, so two reports about different builds carry attachments with the same name.

The Plugins API derives the `Content-Disposition` file name from the plugin's name, so it is not unique. Name each archive by plugin ID and version ID instead. With the Python SDK:

```python
client = anthropic.Anthropic()

plugin_id = "plugin_01Hq3vX8kZcN2mB7pR4tY9wL"
version_id = "pluginver_01Km7tL4pR9xF5sU2zV3jP6q"

with client.organization.plugins.versions.with_streaming_response.download(
    version_id,
    plugin_id=plugin_id,
) as response:
    response.stream_to_file(f"{plugin_id}_{version_id}.zip")
```

This streams the version's stored zip to disk, and the file name now identifies the build. `version_id` must be a real version ID, not `latest`.

The download needs an Enterprise Admin API key with `read:plugins`. The API works for Claude Enterprise organizations only, not Claude Console organizations or organizations with HIPAA readiness enabled.